**I'm poking around the NVIDIA OpenShell policy example in Anthropic's claude-quickstarts repo. Am I right that the `hello` profile is just for agents that read web pages, with no write access needed?**

Yes. The profile's task file, `managed-agents/self-hosted-sandboxes/openshell-policy/policy/profiles/hello/task.md`, describes agents that fetch public web pages and summarize them. It then states the access they should need: "read access to the sites a task names, through curl, and nothing else." That sets three limits. The access is read-only, the tool is curl, and the reachable sites are only those a given task names, not the web at large. The example's README explains that each kind of Claude Managed Agents agent gets a signed ceiling, a file stating the most network access its sessions may ever hold.